**Rate limits and scheduled agents: who handles what?**

It depends on where the limit is hit. A Claude Managed Agents scheduled deployment (beta) first has to create a session at each trigger. If that session creation is rate-limited, the attempt is recorded immediately as a deployment run with the error type `session_rate_limited_error`. No retry follows, and the schedule makes its next attempt at the next scheduled occurrence. Once a session exists, rate limits on the underlying API calls inside it are handled by the session itself. To find the creation failures with the Python SDK, filter for runs with errors:

```python
for run in client.beta.deployment_runs.list(
    deployment_id=deployment.id,
    has_error=True,
):
    print(run.created_at, run.error.type, run.error.message)
```